**`scope` in a GitHub entry**

`scope` lists GitHub OAuth scopes, separated by spaces, in a GitHub entry of `managedMcpServers` for Claude Desktop on 3P (third-party). The scopes apply to the entry's client ID, so the field needs `clientId` to be set. When `scope` is unset, Desktop's default scopes are used. GitHub Apps ignore the field because their registration sets the scopes.

```json
{
  "name": "github",
  "server": "github",
  "clientId": "<client-id>",
  "scope": "<scope-1> <scope-2>"
}
```